A long-time contributor to the Model Context Protocol (MCP) believes that a rule in the project's main Governance document should be amended. He has persuaded several people in the MCP Governance Working Group and expects that the group can now put the change forward itself.

The group's agreement is only the first of three steps. For amendments to the Governance document, the working group's charter sets this route:

1. The working group reaches consensus to recommend the change.
2. A Lead Maintainer proposes it.
3. The amendment procedure applies.

The group's role is to recommend, and the proposal comes from a Lead Maintainer. This route is specific to the Governance document. Substantive revisions to other governance docs take a separate path, through a Process SEP and a Core Maintainer vote.